**Backend engineer here, comfortable with schemas and callbacks. What carries over to Claude tool use, and what's actually different?**

The integration pattern carries over. You can treat tool use in the Claude API like any other typed interface, in three steps:

1. Define the schema that describes the operation.
2. Handle the callback when the operation is requested.
3. Return a result.

The caller is the new part. On the other side sits a language model that reads the conversation and chooses which function to call and when to call it. If you expose both an invoice lookup and a refund operation, Claude picks between them based on what the user said, and your code executes whichever one it requested.